**Does `{}` mean the feature is off?**

Hannah tests a Model Context Protocol (MCP) client for a design studio. She files a bug because the client skips an optional server feature, and she traces it to code that treats an empty settings value as "disabled":

```json
{
  "extensions": {
    "io.modelcontextprotocol/tasks": {}
  }
}
```

In MCP revision `2026-07-28`, `extensions` is the capabilities field that maps extension identifiers to settings objects. An empty object indicates support for the extension with no additional settings, so this server does support the Tasks extension.

Each extension specifies the schema of its own settings object. For example, a client advertising the MCP Apps extension, `io.modelcontextprotocol/ui`, can send `{"mimeTypes": ["text/html;profile=mcp-app"]}`. Hannah's fix has the client treat the identifier's presence as support and read any settings according to that extension's schema.